**Every lesson finished, but no badge**

Reaching the end of all the lessons in a Claude Academy course isn't what triggers the award. What counts is a pass on each lesson quiz, plus a pass on the final assessment in courses that have one. A learner who is still empty-handed should look at the course page for a quiz left unpassed. There is no wait after that final pass: it causes the completion badge to be issued right away.